**Content security policy in MCP Apps**

An MCP App is an interactive interface that appears within Claude's conversational flow. Claude applies a content security policy (CSP) to it, and that policy begins closed: every external origin is blocked by default. An app that calls an API, loads a script from a CDN, or embeds another site has to name those origins first.

The declaration is made per resource. Each `ui://` resource lists the origins it needs in `_meta.ui.csp`. That object goes on the content item returned by the `resources/read` handler, next to the rest of the resource's `_meta.ui`. The following `_meta` object allows one origin of each kind:

```json
{
  "_meta": {
    "ui": {
      "csp": {
        "connectDomains": ["https://api.example.com"],
        "resourceDomains": ["https://cdn.example.com"],
        "frameDomains": ["https://editor.example.com"]
      }
    }
  }
}
```

Each list permits a different kind of request. `connectDomains` covers origins that the app reaches with `fetch`, `XMLHttpRequest`, or a WebSocket. `resourceDomains` covers origins that supply scripts, styles, images, fonts, media, and web workers. In the example, data requests go to `https://api.example.com`, and assets such as a stylesheet or a font come from `https://cdn.example.com`. The third list, `frameDomains`, names origins shown in an `<iframe>`, and it takes effect only when Claude also allows those origins for the connector.

One field has no effect in Claude. If an app sets `baseUriDomains`, Claude ignores the value, and the base URI stays on the app's own origin.